**Skill health table in Claude Tag analytics**

Skill health is a table in the Skills view of Claude Tag analytics, the beta view that Anthropic announced on October 26, 2026. The table lists runs along with three statuses: Active, Rarely used and Unused. The Skills view that contains it shows how often Claude runs each skill attached in an organization's Slack channels and which skills go unused.